"If you were my coach, how would you critique this?" is the kind of prompt employees at one financial services company give Claude to uncover blind spots. Treating Claude as a strategic advisor in this way has been invaluable, Anthropic's case study says, when preparing executive communications tailored to particular stakeholders. The employees work at IG Group, which uses Claude for Work across its departments.